**Q: Just connected my first MCP server to Claude Code. Its readme mentions "prompts" as well as tools. Where do I find those?**

They show up as commands. An MCP (Model Context Protocol) server can expose prompts, and Claude Code makes those prompts available as commands you run yourself. Type `/` at the Claude Code prompt to see all the commands available to you, and the ones from MCP servers are included in that list. Each appears in the form `/servername:promptname (MCP)`. One exception: prompts from a server named `anthropic-skills` don't appear, because Claude Code reserves that name for skills synced from claude.ai.